**Can I reuse computer use advice when building a browser executor?**

*I'm new to this and writing the code that carries out Claude's browser actions myself. Most implementation tips I've found are written for the desktop-control tool. Do they apply to me?*

They do. The code you're writing is a browser executor: it runs each call from the browser use tool (`browser_toolset_20260801`) against your own browser automation. Anthropic's guidance for the computer use tool, which gives Claude a whole desktop, extends to browser executors in three areas:

- Optimizing model performance with prompting.
- Managing screenshot history.
- Following implementation best practices, namely action delays, action validation, and logging.

Read those parts of the computer use tool's guidance and apply them to your browser executor, even though they were written for desktop control.